Three people at a concert-venue booking startup each believe that someone else is arranging zero retention for their scheduling assistant on Claude Platform. A developer writes out who does what, and in which order.

For an organization's own use, Enterprise Frontier Safeguards (EFS), the beta Zero Data Retention offering for Claude's most capable models, takes three steps:

1. Open the Programs page in the Claude Console at `platform.claude.com/settings/programs`. If **Enterprise Frontier Safeguards** isn't shown there, apply for it.
2. After Anthropic confirms that the organization is eligible, an Organization Admin accepts the terms from the same Programs page.
3. Follow the EFS setup guide for the platform. EFS requires the startup's own bucket.

Accepting the terms gives access only to organizations that don't process protected health information (PHI).